**My captured conversations include a `send_invoice` tool call. Will replaying them email customers twice?**

No. Replaying a captured Claude API Messages request, as you do when testing whether earlier thinking blocks stay valid (preserved thinking, on models such as Claude Sonnet 5.5), does not run your application's own tools. The capture already holds the result that `send_invoice` returned the first time, and the replay sends that recorded history.

Server-side tools are the exception. Web search, code execution and MCP connectors declared in the request run again on the API side if the model calls them, so an invoicing action exposed through an MCP connector could fire. Setting `tool_choice` to `none` prevents those calls, and the `drop_block_probe.py` replay script does that on every request that declares tools.